**What credential do the WIF admin endpoints want, and is it limited to my workspace?**

*I assumed a token bound to one workspace could only touch that workspace's federation resources. Right?*

That assumption doesn't hold for these endpoints. Every Claude Admin API request that manages Workload Identity Federation (WIF) service accounts, issuers or rules authenticates with an OAuth bearer token carrying the `org:admin` scope. That scope grants access to the whole organization, and the WIF management endpoints ignore any workspace binding on the token.

The restriction lies in who can hold the scope. Anthropic grants `org:admin` only to users and service accounts that have the admin role, so a principal without that role cannot obtain a suitable token.